Owen administers the network for a wholesale nursery. He allowed Anthropic's traffic through to the company's remote MCP server, and the logs confirm that Claude reaches it. Staff still can't finish signing in to the connector, and the developers insist the server is healthy.

The place to look is the login system. During OAuth discovery Claude also sends requests to the authorization server, and those requests come from the same IP range as its requests to the MCP server: Anthropic's published egress range. A web application firewall (WAF) in front of the identity provider can therefore break the flow even when the MCP server itself is reachable. Owen checks the WAF that guards the identity provider and makes sure it lets that range reach the host, including the `/.well-known/` paths where the authorization server serves its discovery metadata.